Sending Claude Code's API requests through a proxy and stopping automatic compaction can both be done from one block in `settings.json`:

```json
{
  "env": {
    "DISABLE_AUTO_COMPACT": "1",
    "ANTHROPIC_BASE_URL": "https://proxy.example.com"
  }
}
```

The proxy address goes in `ANTHROPIC_BASE_URL`, and the compaction switch is `DISABLE_AUTO_COMPACT`. Both sit under `env`, the setting that defines environment variables for every session and for the subprocesses Claude Code starts.